**I've always spread `eager_input_streaming` onto my Claude tools after creating them. Is that still the required pattern?**

Only before `@anthropic-ai/sdk` 0.136.0. From 0.136.0 onward, `betaZodTool` takes the flag as an ordinary option. Here is a weather tool for the TypeScript tool runner (beta) whose arguments stream as they are generated:

```typescript
const getWeather = betaZodTool({
  name: "get_weather",
  description: "Get current weather for a location",
  inputSchema: z.object({
    location: z.string().describe("City and state, e.g., San Francisco, CA"),
  }),
  run: async ({ location }) => `72°F and sunny in ${location}`,
  eager_input_streaming: true,
});
```

Projects on earlier releases keep your pattern: `{ ...betaZodTool({...}), eager_input_streaming: true }`. Either way the flag matters, because without it the API buffers each tool-input parameter and the `input_json_delta` events show up in one burst at the end.